Sofia develops a captioning service and has a Linux bot sitting in Zoom town-hall meetings. Before she passes sound to her speech engine, she has to tell it what kind of samples it is getting and how many bytes arrive.

The Zoom Meeting SDK for Linux exposes this through the class `AudioRawData`. The Linux reference in the partner-built Zoom plugin (anthropics/knowledge-work-plugins) gives four methods. `GetBuffer()` returns the audio buffer as `char*`. `GetBufferLen()` returns its length in bytes, `GetSampleRate()` the sample rate in Hz, and `GetChannelNum()` the number of channels; these three return `uint32_t`.

The audio is uncompressed PCM, 16-bit and little-endian. The sample rate is typically 32000 Hz, and there is either 1 channel (mono) or 2 (stereo). Because 32000 Hz is the typical rate and the channel count can be either value, Sofia reads both from `GetSampleRate()` and `GetChannelNum()`.